**Following child threads from the primary stream**

A client that watches the primary stream of a Managed Agents session (Claude API, beta) can see the state of child threads, because their status changes are cross-posted there as well as emitted on each thread's own stream. A thread that starts executing produces the running event (`BetaManagedAgentsSessionThreadStatusRunningEvent`). Yielding to wait for input produces the idle event (`BetaManagedAgentsSessionThreadStatusIdleEvent`). An automatic retry after a transient error produces the rescheduled event (`BetaManagedAgentsSessionThreadStatusRescheduledEvent`). A thread that takes no more input is reported by the terminated event (`BetaManagedAgentsSessionThreadStatusTerminatedEvent`).